A Get Tunnel request to Anthropic's Admin API retrieves one MCP tunnel in the caller's organization. In curl it looks like this, with the tunnel ID in `$TUNNEL_ID`:

```bash
curl https://api.anthropic.com/v1/organizations/tunnels/$TUNNEL_ID \
    -H 'anthropic-version: 2026-10-21' \
    -H 'anthropic-beta: mcp-tunnels-2026-05-19' \
    -H "Authorization: Bearer $ANTHROPIC_API_KEY"
```

The endpoint is deprecated, so this call works for existing integrations only during the migration window. New integrations should use `/v1/tunnels` on the Claude API.